**Handling an internal failure on Anthropic's side**

Sometimes a Claude API call fails because something unexpected went wrong inside Anthropic's systems. That failure comes back as status 500 with type `api_error`. A response header of `x-should-retry` set to `false` is the signal not to try the call again. For a failure that keeps recurring, reach out to support and give them the request ID.